Knowing whom to contact is only half of the chore for a solo marketing consultant. Once his prospects are sorted, he still has emails to write and calls to arrange, and he wants to move straight on to those.

The happy-path example of the lead-triage skill in Anthropic's Small Business plugin closes its ranked list by offering exactly those two next actions:

```
Draft follow-ups for any of these? (e.g., "draft for 1 and 2")
Propose call slots? (e.g., "find times for Sarah and Marcus")
```

The first offer is to draft follow-up emails for whichever leads the owner picks, here identified by their rank numbers. The second is to propose call slots for chosen leads, here identified by first name. Sarah and Marcus are the two top-ranked sample leads in the example. The consultant would choose the leads and the action in a short reply of the same kind.